Yesterday Kofi sent a long refactoring job to run in the background, and today he wants to pick that conversation up again. He has also noticed that reopened conversations sometimes came back on a different model after he switched models in another terminal.

Claude Code 2.1.144 (May 19, 2026) dealt with both. It extended `/resume` to background sessions: those started with `claude --bg` or from agent view appeared in the list alongside interactive sessions, each marked with `bg`. Kofi types `/resume`, looks for the `bg` marker, and picks his refactoring session.

The model surprise was fixed in the same release. A resumed session kept the model it had been using and no longer picked up a `/model` choice made in another session, so switching models elsewhere leaves the refactoring session's model alone when he resumes it.